Your server could end up making model calls with the API key, auth token, or base URL from your own shell. This happens in self-hosted Claude Managed Agents when Docker Compose runs in a terminal that has those variables set, since Compose passes them along to the server. When restoring a backup, pick one terminal for all `docker compose` commands, and before the first of them run `unset ANTHROPIC_BASE_URL ANTHROPIC_API_KEY ANTHROPIC_AUTH_TOKEN` there.